A new hire at a retailer types `/import` in Claude Code and finds that it isn't available, though it worked at her last job. All she knows is that the company "uses Google Cloud," and Claude has two offerings there.

The environment variable settles which one. Her shell sets `CLAUDE_CODE_USE_VERTEX` to use Claude Code with Google Cloud's Agent Platform, formerly Vertex AI, so her provider is Google Cloud (Google managed). The other offering, Google Cloud (Anthropic managed), uses `CLAUDE_CODE_USE_ANTHROPIC_GOOGLE_CLOUD`.

On Google Cloud (Google managed), the `/import` and `/design-sync` commands are not available, so her install isn't broken. The provider also lacks the deprecated Advisor, Channels, the analytics dashboard, and server-managed settings. All features that require a Claude subscription, meaning a claude.ai sign-in, are out as well, including Remote Control and cloud sessions. Desktop is the partial exception, available through Claude Desktop on 3P.